**Newbie question: how do a memory store's files physically get into my container when I host the Managed Agents sandbox myself?**

Your worker copies them in. For a self-hosted Claude Managed Agents session with a `memory_store` resource, the `EnvironmentWorker` class from the Python, TypeScript or Go SDK downloads every attached store into `/mnt/memory/<store-name>/` and then syncs it on an interval. That SDK worker is required: the `ant` CLI worker mounts no memory stores, and the C#, Java, PHP, Ruby and Rust SDKs don't offer this.

A `cloud` session works by a different mechanism. Anthropic mounts the store at `/mnt/memory/<name>/` as a live FUSE mount. Note that self-hosted sessions on Claude Platform on AWS and on Claude Models on Google Cloud (Anthropic managed) can't use memory stores at all.